Hourly metering and monthly invoicing are two separate schedules in Claude Consumption Unit (CCU) billing. Anthropic reports the CCU quantity each hour, to AWS Marketplace for Claude Platform on AWS and to the Azure Marketplace for Claude in Microsoft Foundry, while invoices are issued once a month. Payment on both platforms is in arrears only (postpaid), and prepaid credits are not available.